**Q: My scheduled reviewer has one JSON schema for the first pass. The second pass needs to point back at the first. Do I copy the schema and add fields?**

Merge it instead, so the shared fields live in one place and the two schemas can't drift apart. The Claude Cookbook scheduled repository reviewer recipe (Claude Agent SDK for Python, published August 26, 2026) adds three required properties. `previous_review_id` and `previous_finding_ids` point back at the first review, and `resolved` lists the previous finding ids that no longer apply. `FIRST_REVIEW_SCHEMA` is the baseline schema, which requires `review_id`, `verdict` and `findings`.

```python
CONTINUITY_PROPERTIES = {
    "previous_review_id": {"type": "string"},
    "previous_finding_ids": {"type": "array", "items": {"type": "string"}},
    "resolved": {"type": "array", "items": {"type": "string"}},
}
FOLLOW_UP_REVIEW_SCHEMA = FIRST_REVIEW_SCHEMA | {
    "properties": FIRST_REVIEW_SCHEMA["properties"] | CONTINUITY_PROPERTIES,
    "required": [*FIRST_REVIEW_SCHEMA["required"], *CONTINUITY_PROPERTIES.keys()],
}
```

The merged schema requires all six fields.